**Our agent's tool arguments are sometimes long, and the call arrives half-written. I figured I'd change the prompt and resend. Is that the fix?**

Leave the prompt alone and raise the output limit. When a Claude Messages API response stops with `max_tokens` in the middle of a tool call, resend the same `messages` and `tools` with more room. For requests without strict tools, the Python check is:

```python
if response.stop_reason == "max_tokens":
    last_block = response.content[-1]
    if last_block.type == "tool_use":
        response = client.messages.create(
            model="claude-opus-5-6",
            max_tokens=4096,
            messages=messages,
            tools=tools,
        )
```

Strict tools need a broader rule. There the response can omit the cut-off call entirely, so inspecting the final block may find nothing. Retry with a higher limit after every `max_tokens` stop in that case. Requests with Resumable Messages (beta) enabled follow that feature's steps instead.